**Comparison: the prompt behind Anthropic's prompt generator and the templates it writes**

Anthropic's Console prompt generator, announced in May 2024, is based on a long prompt that uses many of the techniques found in the templates it produces. Anthropic made that full prompt viewable in a Colab notebook.

| Technique | The generator's own prompt | A generated template |
|---|---|---|
| Thinking before writing | It encourages Claude to plan the template's structure before writing it. | A product recommendation template has Claude brainstorm 3 recommendations in a `<scratchpad>`, each with a brief rationale, from the customer's transaction history. |
| XML tags | A strong "spine" of tags marks the beginning and end of each section for legibility. | Variables, the input fields for custom data, often sit between tags to delineate the parts of the prompt. |

The first row describes chain-of-thought reasoning, the practice of giving Claude time and space to collect its thoughts before it answers. According to Anthropic, this allows responses to complex queries to be more thorough and better reasoned.

The second row is visible in Anthropic's template for translating code to Python:

```
Your task is to translate a piece of code from another programming language into Python.

Here is the code to translate:

<code>
{{CODE}}
</code>

The code is written in {{LANGUAGE}}.
```

Only one of the two variables is tagged. `{{CODE}}` is longer and more ambiguous, so XML tags mark it, while `{{LANGUAGE}}` is simple and stays inline in its sentence.

The generator's prompt also teaches by demonstration. It holds numerous examples of task descriptions and prompt templates, which show Claude how to move from a description of a task to a template.